`mcp_server_url` on a vault credential and `url` on an agent's Model Context Protocol (MCP) server are both normalized before Claude Managed Agents (beta) compares them. Normalization lowercases the scheme and host, and it strips default ports and trailing slashes. Host casing, a default port or a trailing slash therefore cannot break the match between credential and server. A different path, a different subdomain or a non-default port does break it.